**Decision guide: a plugin is absent from the Plugins page in Claude Desktop on 3P**

Use this guide when a plugin marketplace, the `marketplace.json` catalog of your organization's plugins, loads in Claude Desktop on 3P but one of its plugins doesn't appear on the **Plugins** page. Each question points to one cause.

**Is the plugin's folder a git submodule?** Claude Desktop doesn't fetch submodules. The page shows "Some plugin files couldn’t load", and it can also show "1 configured marketplace couldn’t load". Put the plugin's actual files where the submodule was. If the entry's `ref` pins a commit, update `ref` as well.

**Is the plugin's `plugin.json` stored in Git Large File Storage (LFS)?** Claude Desktop doesn't fetch LFS files either, and a plugin whose `plugin.json` lives there can be missing from the page. The repository's owner needs to move the file out of LFS and commit it as a regular file.

**Does `main.log` contain `archive has no sha256`?** The plugin's archive lacks a digest. Add the archive's digest to `marketplace.json`.

**Is the archive served from a different origin than the catalog?** Move it, so that the archive and `marketplace.json` come from the same origin.

**Does `marketplace.json` set `metadata.pluginRoot`?** Claude Desktop doesn't add `pluginRoot` to a plugin's path. Spell out each `source` as `./` followed by the full path from the repository's root, with forward slashes, such as `./plugins/expense-policy`.